Billing questions, technical problems, account matters, and questions about Claude itself belong with Anthropic: the support center is at support.claude.com, account settings contain help options, and every Claude response has a thumbs down button for flagging concerns. The organizations behind Claude's crisis support resources can't handle these topics. Helpline responders specialize in emotional and mental health support, and Koko supplies the safety plan tool, and both operate separately from Anthropic.